Should Claude enroll itself with the login service, or should someone create the client by hand? A translation agency's developer faces the choice while connecting a glossary MCP server to Claude Enterprise through an MCP tunnel.

**Tunnel OAuth configuration**, the connector setting that holds the OAuth URLs, works with either choice, but the form differs. Dynamic client registration requires **Registration endpoint**, for example `https://auth.abc123.tunnel.anthropic.com/oauth/register` on the authorization server's route. It also limits **Requested scopes**, because each entry has to be among the scopes that Claude registers. With the agency's own OAuth client, **Registration endpoint** must be blank and the Owner enters the client ID. That client's callback URL is `https://claude.ai/api/mcp/auth_callback`. The form selects **Your own OAuth client** when the Owner turns the setting on, so the developer's handover should say which option to choose.